The Model access list in Organization settings > Models is where a Claude Enterprise organization enables or disables each Claude model. To enable one, find the model, switch its toggle on, pick the roles that can access it from the role dropdown, and click "Save." Disabling goes in the other order: deselect the roles in the role dropdown, switch the toggle off, then click "Save." If any custom role uses the model being disabled as its default (the model new conversations start on), a prompt requires changing that role's default before the change can be saved.